Employees who log in through Okta, Microsoft Entra ID or a similar identity provider, and who lack Google accounts, have two paths to Google Cloud's Agent Platform (formerly Vertex AI) in Claude Desktop on 3P. One is to provision Google identities that the identity provider backs and have people use in-app Google sign-in. The other needs no Google identities and is the recommended one: in-app Workforce Identity sign-in.